Changing the role on a Plugin share in claude.ai re-grants the share, so the timestamp that the Claude API reports for it becomes the moment of the role change. A reported time is therefore not always the date on which the Plugin was first shared. For a share whose role was never changed, it is the time the share was given. The date-time field is `granted_at`, returned on every share by List Plugin Shares in the Plugins API, which only Claude Enterprise organizations can use.